Mirela builds a Windows app for a science museum, and she wants remote school groups on a Zoom session to see her computer-generated planet animation in place of a webcam picture. She has written a class that produces frames but has not yet connected it to the session.

The Send Raw Video example in the partner-built Zoom plugin's Windows Video SDK skill (in anthropics/knowledge-work-plugins) shows the connection. It fetches the video helper, gives up if the helper is null, creates a `VideoSource` (a class implementing `IZoomVideoSDKVideoSource`), hands it over with `setExternalVideoSource`, and compares the returned code with `ZoomVideoSDKErrors_Success`:

```cpp
IZoomVideoSDKVideoHelper* videoHelper = sdk->getVideoHelper();
if (!videoHelper) return;

VideoSource* videoSource = new VideoSource();

ZoomVideoSDKErrors err = videoHelper->setExternalVideoSource(videoSource);
if (err != ZoomVideoSDKErrors_Success) {
    std::cout << "setExternalVideoSource failed: " << err << std::endl;
    return;
}

videoHelper->startVideo();
```

A failed registration prints the error and returns before video starts.